Priya leads a small web agency, and three of her developers asked how to switch the Claude model in Claude Code. One wanted to change it mid-task, one wanted a different model for a single afternoon, and one wanted the same model every time.

Claude Code has one method for each need:

- The `/model` command, typed inside a running session, changes the model instantly. It works in Claude Desktop and in the terminal.
- The `--model` flag, added when launching Claude Code in a terminal, makes a one-time change for that session only.
- The `ANTHROPIC_MODEL` environment variable, exported in the shell config file, sets a permanent default for terminal sessions.

The afternoon experiment and the permanent zsh default look like this for Opus 5.5:

```bash
claude --model claude-opus-5-5
echo 'export ANTHROPIC_MODEL="claude-opus-5-5"' >> ~/.zshrc
```